Marcus maintains a busy codebase, and routine upkeep eats his week: sorting feedback, reviewing changes, writing status updates. He wonders how it could be split among AI agents without losing track of who does what.

Anthropic's "Building effective human-agent teams" (June 24, 2026) describes Claude agents sharing the day-to-day maintenance of a codebase by triaging feedback, planning, writing code, reviewing changes and reporting status. Each agent owns a clear task and works on its own schedule, while people set the goals and review output. To keep track, an engineering team at Anthropic started creating rosters that codify human and agent roles, because doing so made driving their work much easier and more concrete. Following that model, Marcus would write down which agent owns each maintenance task and keep goal setting and output review for the humans.